**Linked material and Claude's own output aren't label-checked**

A document can contain linked or embedded material, and Claude's decision to block rests on the Microsoft Purview label of the document itself, never on what it links to or embeds. New files and emails written by Claude go through no label check either. Both gaps belong to sensitivity label blocking, the feature in beta for Enterprise plans, and they are among the reasons it shouldn't replace an organization's own access controls.